"Do we need a calendar reminder to reissue this by hand?" A new hire at a climbing gym chain asks the question after finding the connection that lets Claude read class schedules from an internal server. It is an MCP tunnel in Claude Enterprise, and the answer turns on who issues its server certificate.

If the gym uses its own certificates, three tasks are done by hand: adding the certificate authority (CA) to the tunnel, checking each server certificate before deploying it, and renewing it before the expiry date. A reminder makes sense in that case, since no job renews a certificate that the gym issued, and requests fail once it expires.

If the tunnel's setup component issues the server certificate, those manual tasks don't apply. The new hire's job is then to check that renewal runs.